Detection speed, as Anthropic's "Zero Trust for AI Agents" guide defines it, is how quickly a team becomes aware that an agent is behaving unexpectedly. It is measured from the occurrence of the anomaly to human awareness. For critical systems the guide sets a target of detection within an hour, and it notes that the difference between minutes and days translates directly to damage contained.